The Lightfield plugin for Claude, which connects Claude to the Lightfield customer relationship management (CRM) system, provides five tools. Its Claude marketplace listing names them as follows:

- `get_current_user`
- `get_lightfield_api_details`
- `read_from_lightfield`
- `search_lightfield_api_docs`
- `write_to_lightfield`

Two of the names begin with `get`, and the other three begin with `read`, `search` and `write`.